**Comparison: words for products, rivals and people in the brand-review skill**

The terminology guidance of the brand-review skill, in the marketing plugin of Anthropic's knowledge-work-plugins repository, treats three kinds of reference differently: to the brand's own products, to its market, and to people.

| Area | What it concerns | What the skill lists |
|---|---|---|
| Product and feature names | The brand's own offerings | Official capitalization; full name versus shorthand; "the" before a name or not; versioning in copy; when trademark and registration symbols are required and when to omit them |
| Competitor and category terms | The market | How to refer to the category; whether to refer to competitors by name or generically; competitor-coined terms to avoid; preferred differentiation language |
| Inclusive language | People and readers | Gender-neutral wording; person-first language where appropriate; avoiding culturally specific idioms that may not translate |

The first area is a set of open choices. The skill does not say how a name should be capitalized or whether it takes "the". It says only that terminology management should cover those points.

The second area is also mostly left to the brand. Naming a competitor and describing one generically are both presented as options. For the product category, the direction given is to use the brand's own preferred framing.

Inclusive language differs in being written as direct instructions. For an unknown individual, for instance, the skill specifies they/them. Two of its instructions carry conditions: person-first language applies "where appropriate", and the idioms to avoid are the culturally specific ones that may not translate.